**Q: I'm new to Zoom's Windows Meeting SDK and it has dozens of features. Do I have to learn each one separately?**

No, according to the zoom-meeting-sdk-windows skill, part of the partner-built Zoom plugin in Anthropic's knowledge-work-plugins GitHub repository. The skill teaches one three-step pattern that it calls universal:

1. Get the controller, which follows the singleton pattern.
2. Implement an event listener, which follows the observer pattern.
3. Register the listener and use the feature.

The skill says the SDK "follows a perfectly consistent architecture" and that "every feature works the same way." Once you understand the pattern, it says, you can implement any of the SDK's 35+ features just by reading the SDK headers.